**Checking the last message before summarizing an agent's history**

Before submitting the older part of a tool-using conversation for summarizing, look at its final message. Should that message be an `assistant` turn with a tool call whose result lies further on, the Claude API will reject the compaction request. Moving the split earlier keeps both call and result in the verbatim part, while moving it later puts both into the summary. This placement requirement governs the cut point in keep-tail compaction, a beta feature enabled with `compact-2026-09-04`.